**The webhook refresh loop in the MCP Events client SDK**

The refresh loop is a background task that the client SDK runs for webhook subscriptions under the non-normative SDK guidance of MCP SEP-3415 (Events extension, created 2026-10-05). It calls `events/subscribe` again before the time given in `refreshBefore`. For a no-expiry grant, it drops to an occasional health-check cadence. On each refresh the SDK monitors `deliveryStatus` to detect delivery failures. Cancelling cleans up eagerly, because the SDK calls `events/unsubscribe`, shown here in the illustrative Python client:

```python
await sub.cancel()
```